An insurance-quote builder on Claude Managed Agents has a lead agent that lists several predefined agents, including a rarely used one for boat policies. The developer asked for the agent to keep working during slow calls, and session creation was rejected even though the lead agent's model supports that.

The request was `async_tools={"type": "enabled"}`, and the rejection was a 400 with `error.details.error_code: "async_tools_unsupported"`. The model check is wider than the lead agent. The API checks the agent's model after any overrides, and also the model of each predefined agent that the agent lists, even one the session never starts. It doesn't check the advisor's model.

The boat-policy agent can thus cause the failure without ever running. The developer should look at any model override and at each listed agent's model, and can rule out the advisor. Creating the session without the field is the fallback.